Imagine that the last attempt to delete a project in claude.ai's new projects experience (one ongoing conversation that Claude coordinates) timed out instead of returning 200. A Claude Enterprise organization checks by reading the project again through the Compliance API, with a key that holds the read scope and covers the project's organization. Seeing the project means that deletion hasn't finished. Getting 404 usually means removal, on the condition that List projects or a similar read returned it right before the delete. Any other 404, and any 403, is inconclusive. The endpoint for this check is Get project details.